New earnings, guidance, or revised assumptions are the data that a financial model may need to take in when it is updated. In Anthropic's anthropics/financial-services GitHub repository, the equity-research plugin has a slash command that directs Claude to plug those inputs into the model, and to do so by first loading a skill. Both the command and the skill it loads are called `model-update`. The command file, `plugins/vertical-plugins/equity-research/commands/model-update.md`, words the step this way:

```
Load the `model-update` skill and plug in new earnings, guidance, or revised assumptions.
```